AI Agents for GoHighLevel, a MakeBox plugin in the Claude plugin marketplace, includes eight skills. They are `create-ai-agent`, `more-gohighlevel-tools`, `review-agent-answers`, `set-agent-actions`, `set-agent-hours`, `show-ai-agents`, `switch-agent-mode` and `write-agent-instructions`. Seven of them deal with AI agents, while `more-gohighlevel-tools` reads or changes the parts of GoHighLevel other than AI agents.